**claude.ai connectors in Claude Code self-hosted sessions**

claude.ai connectors, such as GitHub, Slack and Linear, are listed in a Claude Code self-hosted session only after you have connected them in claude.ai Settings. A connector you haven't yet connected doesn't appear. Connect it in Settings first, then start a fresh session to pick it up. Self-hosted environments run Claude Code cloud sessions on runners deployed inside your network, and they are in public beta on Team and Enterprise plans.